Serving one session's model requests from US inference, with the stored agent left as it is, takes a `model` override in the Claude Managed Agents beta. That override swaps out the whole `model` object, so the model ID has to be written again even when it isn't changing. With the Python SDK:

```python
session = client.beta.sessions.create(
    agent={
        "type": "agent_with_overrides",
        "id": agent.id,
        "model": {"id": "claude-opus-5-6", "inference_geo": "us"},
    },
    environment_id=environment.id,
)
```

Creation checks `"us"` against the workspace's `allowed_inference_geos`. The response reports the pin in `session.agent.model.inference_geo`, and the request field that set it is `inference_geo`.